A customer success lead has finished a step-by-step agent demo and now wants to design an agent herself. She assumed she would have to write each lookup function and each specialist helper from scratch, and she has no time for that.

Part 2 of the Agent SDK Workshop (anthropics/agent-sdk-workshop), the breakouts, lets her build by selection. A breakout is a use-case exercise for the Claude Agent SDK for Python in which the participant assembles an agent from ready-made parts. The library offers 19 pre-built tools in 6 categories and 6 sub-agents, which are specialists the main agent can delegate to.

All her choices go in one place. Each breakout has its own `config.py`, where she picks which tools and sub-agents to enable and writes the system prompt. She then runs her agent with `./workshop breakout <name>`.